An organization that has the standalone Claude Science desktop app turned off has not necessarily removed Claude Science for its members, because they might still be able to use Claude Science in Claude. To learn whether the desktop app itself is on, call the Compliance API endpoint `GET /v1/compliance/organizations/{organization_id}/settings`, which returns Boolean settings for that app among the organization's effective settings, and read `claude_science_enabled`.